**Adding system-prompt instructions for one invocation only**

Extra instructions can be layered onto Claude Code's system prompt for a single run while leaving Claude's default role unchanged, and nothing carries over to later sessions. The price is more input tokens, softened by prompt caching once the session's first request has been made, plus more output tokens if the instructions call for longer or wordier replies. Anthropic's June 18, 2026 article "Steering Claude Code" identifies the mechanism as the `append-system-prompt` flag, supplied at invocation time.